**Sizing exercise: how much work is this port?**

A team runs a code-migration agent built on Claude Managed Agents and plans to move it to Claude Models on Google Cloud (Anthropic managed), where Anthropic runs the Claude API and the team reaches it through a Google Cloud project. The first estimate listed one task, "repoint the client." Going through the components produced four.

**Task 1: replace credentials.** The app holds an API key, and a provisioning script holds an Admin API key to manage workspaces. Neither kind of key is supported. Both programs move to Google Cloud credentials. The script's purpose survives, since workspaces can be managed through the Admin API as well as the Claude Console.

**Task 2: write a worker.** The agent runs in a self-hosted sandbox (beta) using the TypeScript SDK's pre-built worker. That worker doesn't support this offering, and neither do the ones in the Python SDK, the Go SDK, or the `ant` CLI. The team must implement a worker that calls the Environments Work endpoints directly and grant it the IAM roles and permissions for environments.

**Task 3: split sessions by memory use.** Some sessions use memory stores (beta). Memory stores aren't supported in self-hosted sandboxes here, so those sessions have to run in a cloud environment. If every session moved to a cloud environment, Task 2 would disappear.

**Task 4: leave one piece behind.** The roadmap includes a companion app that uses signing in with Claude (beta). This offering doesn't support the feature, so that app gets created in an organization on the first-party Claude API.